**My manager asked me to summarize the Claude Spend Limits API in a few lines. What does it do, and who can use it?**

It gives a Claude Enterprise organization three abilities. Admins can set a spend limit on each member, see which level each member's limit is inherited from, and review or act on members' requests for a higher limit. Eight endpoints are split evenly across two resources: four under `/v1/organizations/spend_limits` for reading, setting and clearing limits, and four under `/v1/organizations/spend_limit_increase_requests` for listing, reading, approving and denying requests. Calls require an Enterprise Admin API key. Include the eligibility rule in your summary too: the API works for Claude Enterprise organizations only, and Claude Platform (Claude Console) organizations cannot use it.